**Scope of the advisor's retention and HIPAA terms**

No HIPAA eligibility, and zero data retention eligibility that is restricted for Covered Models (Claude Opus 5.6, for instance): these are the data handling terms Claude Platform sets for letting an executor model consult a stronger advisor model mid-generation. Only one endpoint is named as the place where they apply. It is the Messages API endpoint, `/v1/messages`, when the request includes the beta `advisor` tool.